**Claude in Chrome: what the extension does**

Claude in Chrome is an extension for Google Chrome that lets Claude act inside a person's browser. It reads the page the person is signed in to and then clicks, types and fills forms, while the person decides what happens next. Anthropic offers it on all paid plans.

Because it operates through the browser, the extension can reach systems that expose no API (application programming interface, the channel through which programs normally exchange data). Anthropic names internal tools, legacy portals, admin consoles and invoice systems as examples. Claude uses the logins the person already has and works on the tab in front of them. When a job spans several pages, the person drags more tabs into Claude's tab group, and Claude works across all of them.

Used alone, Claude in Chrome navigates, extracts information and takes actions in the browser. Its role changes when it is paired with Claude Cowork. Chrome then serves as the research layer that gathers material from the web, and Claude Cowork turns that material into finished files such as Excel workbooks, PowerPoint decks and formatted reports, with no copying and pasting in between.

Work does not have to be watched from start to finish. A person can start a workflow and move on while Claude completes it in the background. Developers can also use the extension with Claude Code, which connects development workflows to Chrome for testing and iterating.

On data handling, Anthropic states that the extension's use of information received from Google APIs will adhere to the Chrome Web Store User Data Policy, including the Limited Use requirements.